Changing a setting on the command line does not alter a run that is being resumed: the values saved when the run began win, and the user is told so in a single line that acts as a notice, not a stop. Those saved values sit beside the protocol name and the current phase, which begins as "phase: round 1 plan, attempt 1", and any of the seven settings that the original message overrode is marked. The file holding all this is state.md, kept in the run directory by the `/math-proof:siege` skill of Claude Code's math-proof plugin.